**`MCP_TIMEOUT` and `--mcp-config` in `claude -p`**

`MCP_TIMEOUT` is the MCP startup timeout in Claude Code, 30 seconds by default. When `--mcp-config` is combined with `-p`, it caps how long Claude Code waits for still-pending MCP servers before it runs the first turn. This wait requires Claude Code v2.1.221 or later. Two cases differ: a remote server that has a cached tool list skips the wait and is shown as `pending` in the `system/init` metadata event, and a self-hosted environment uses a shorter wait instead.